The Program Status Protocol, identified as OSC 7501, gained support in Claude Code 2.1.295. Claude Code is Anthropic's agentic coding tool that runs in the terminal, and this protocol lets a terminal show which of three states it is in: working, waiting on the user, or done. The display depends on the terminal, since only terminals that implement the protocol can show the status.